**Q: Got a working `confirm` example for the Python computer toolset? I want prompts for anything keyboard-related and nothing else.**

In the Anthropic Python SDK's computer toolset, the callback takes a `BetaComputerConfirmContext` (a beta type from `anthropic.tools.computer`) and returns a `bool`. `context.member` holds the tool name and `context.input` holds the call's input:

```py
import json
from anthropic.tools.computer import BetaComputerConfirmContext

def confirm(context: BetaComputerConfirmContext) -> bool:
    if context.member not in {"type", "key", "hold_key"} and not getattr(context.input, "text", None):
        return True
    return ask_user(f"Allow {context.member}?\n{json.dumps(context.input.to_dict(), indent=2)}")
```

`ask_user` is your own prompt function, and it must return `True` to approve. The `text` test catches clicks, scrolls and drags that press keys. Plain clicks pass without a prompt, so add approval for them if the desktop's applications can send, pay or delete.